Copying a working recipe seemed harmless. A developer who runs a university library's catalog MCP server planned to repeat the first cluster's steps on a second cluster, setup token included, so that librarians could still search from claude.ai when one cluster stopped. Both clusters would serve the same MCP tunnel in Claude Enterprise.

The arithmetic exposes the trap. An install of the tunnel stack that uses a setup token adds a certificate authority (CA), so two such installs add two. A tunnel holds at most two CAs. Both places would be taken, and no room would be left for a CA replacement.

The way around it is to share your own CA between the clusters instead of letting each install add one. The library's two clusters then rely on one CA, and the second place stays free for a replacement.